Plant IT teams agree to schedule a report much more readily than they agree to issue credentials, according to the onboarding interview guide of Anthropic's Claude for Manufacturing plugin. The guide concludes from this that asking IT for a scheduled file is often the quickest way to get data anywhere in the build, and that the same request moves a manual, dragged-in file onto a schedule. The tool for that request is the export request specification, which the `onboarding` skill tells Claude to write.